**Users finish logging in at our IdP, then Claude Desktop refuses the callback over its referrer. What do I change?**

Add the rejected hostname to `additionalRedirectReferrerHosts`. That attribute belongs to `inferenceVertexWorkforceOidc`, the object in Claude Desktop on 3P (since 1.10628.0) that describes your OpenID Connect identity provider (IdP) for Vertex Workforce Identity sign-in. The app already accepts the authorization URL's host as the referrer of the sign-in callback, and this string lists further accepted hostnames, separated by spaces. When the app rejects a callback because of its referrer, the app log names the host to add.

```json
{
  "clientId": "<client-id>",
  "issuer": "https://idp.example.com",
  "additionalRedirectReferrerHosts": "login.example.com mfa.example.com"
}
```